**Decision guide: matching a task to the Runway Dev plugin**

The Runway Dev plugin, found in the Claude marketplace on claude.com, is meant for people who build with Runway's video, image and audio generation. This guide matches common situations to the capabilities that the plugin's listing states.

*You are wiring generation into an application.* The plugin gives guidance on integration through the Runway API and the official Runway SDKs. That guidance spans all three media types: video, images and audio.

*You want to know which models are on offer.* Connect the plugin to your Runway Dev account. The connection lets you inspect the available models.

*A task has returned an error.* Task errors are also open to inspection once the plugin is connected to your Runway Dev account.

*Your Model Routers need attention.* Model Routers is the listing's name for one of the two kinds of item that the plugin can manage. This is done through the account connection.

*You need to review a routing decision.* With the account connected, you can inspect routing decisions that have been recorded.

*You work with real-time avatars.* The listing states that the connected plugin manages existing real-time avatars, meaning ones already in place.

Five of these six situations rest on the link to a Runway Dev account. Among those five, models, task errors and recorded routing decisions are listed as things to inspect, while Model Routers and existing real-time avatars are listed as things to manage.